**We already enforce Inference hooks on prompts and tool calls. How do I dry-run new file rules without loosening that?**

Inference hooks (Claude Enterprise) offer no shadow mode limited to files. Shadow mode, where your AI security server returns verdicts but a deny blocks nothing, applies across the board, so selecting it to trial file checks (beta) also stops prompts and tool calls from being blocked.

To keep enforcing those, stay in your current **Mode** and do the dry run in your server: answer `allow` to every file frame, and log the verdict your rules would have produced. This carries a risk. Failed file frames then count toward the circuit breaker, and if it trips, prompt checks stop as well.